**What does the daily production report in Claude for Manufacturing check before it gives me an OEE number?**

The daily-production-report skill's OEE reference file, `reference/oee.md`, lists five sanity checks to run before reporting. OEE, overall equipment effectiveness, is Availability × Performance × Quality, and the checks cover both those figures and the data behind them:

1. Each component is within 0–100%.
2. The composite is within 0–100%.
3. Total count equals good plus scrap plus rework.
4. Run time is not greater than planned production time.
5. Every asset in the plan appears in the output.

The reference pairs each check with a note on what a failure means or what to report. Claude for Manufacturing is a reference implementation that is not actively maintained or monitored.